**The setup token must be valid and belong to this tunnel**

A setup token is the credential that MCP tunnel setup in Claude Enterprise needs, and it has to be valid for that specific tunnel. Substituting a connect token or a Developer API key produces a 401. Storing another API key can produce 403 `Permission denied`, which a plan or compliance configuration that rules out tunnels can also cause. Another tunnel's setup token produces 404 `Tunnel not found` despite a correct tunnel ID. For each of these, and for `it has no credential`, run setup with a new token.